Every time Hana restarts her debugging session, a new browser tab jumps in front of her editor. She restarts it twenty times an afternoon while fixing a Model Context Protocol (MCP) server for library catalog lookups, and she has taken to closing the tabs by reflex.

What she sees is the normal launch behavior of the MCP Inspector's Web client, the graphical client that `npx @modelcontextprotocol/inspector` starts by default. On launch the command prints a URL that carries a per-launch API token, and it opens that URL in the browser. Setting `MCP_AUTO_OPEN_ENABLED=false` stops the automatic opening:

```bash
MCP_AUTO_OPEN_ENABLED=false npx @modelcontextprotocol/inspector node path/to/server/index.js
```

Hana can then open the printed URL herself when she wants the graphical view. Because the token belongs to one launch, she uses the URL printed by the current run.